**Q: Zoom Team Chat API won't list channels for my app. I assume it's a scope problem. Right?**

That is a good first guess, and the Zoom plugin for Claude points the same way. Its team-chat skill, in the partner-built section of Anthropic's knowledge-work-plugins GitHub repository, says that many "can't list channels" issues come from a missing `chat_channel:read` scope. A scope is a named permission granted to an app, so check whether your Zoom app has `chat_channel:read` before you look elsewhere. The skill says "many" of these issues, not all of them, so if the scope is already in place, the failure has some other cause.